**Q: I'm building a Zoom integration with Claude and keep guessing which permission string each API call needs. Does the Zoom plugin have a lookup for that?**

It does. The Zoom plugin lives at `partner-built/zoom-plugin` in Anthropic's knowledge-work-plugins GitHub repository, and its OAuth skill includes a reference file at `skills/oauth/references/granular-scopes.md`. The file is a set of tables that pair each Zoom API endpoint with its granular OAuth scopes, the permission strings listed for that endpoint. It credits developers.zoom.us/docs/integrations/oauth-scopes-granular/ for its content. Tables are grouped by Zoom product, including Contact Center, Docs and Marketplace, and then by area, such as Teams or File Management. One row, for example, pairs "Get a team" in Contact Center with `contact_center:read:team:admin`.